**Can someone sanity-check these names before I bump the SDK?**

*Our utilities module uses `READ_MAX_BYTES` and `BetaBase64PDFBlockParam`, and it has this line. Moving the `anthropic` Python SDK from 0.x to 1.x.*

```python
from anthropic import ProxiesTypes, Transport
```

All four names are on the list of renamed or removed exports in 1.x, so plan on editing that module. For `ProxiesTypes` and `Transport`, the condition is where they come from: they count when imported from `anthropic`, as yours are. A `Transport` class that you defined yourself or took from another library is an unrelated use of the same name and stays.

`BetaBase64PDFBlockParam` and `READ_MAX_BYTES` can be found as literal strings with `rg -n -F`. Search your tests and in-scope docs for the four names as well.